The `mcp-proxy` log has to be read on every cluster or host when a Claude Enterprise MCP tunnel runs on more than one. For the tool-call test, in which a member asks Claude to use a connector's tool, repeat the call until each install shows a new `request completed` line. The exception is a procedure that names which install to test. Research preview tunnels need release 3.0.0 or later. On a Docker Compose host, run this in the deployment directory within 2 minutes of the call:

```bash
docker compose logs --since 2m mcp-proxy | grep "request completed"
```